Claude Managed Agents (beta), Anthropic's managed agent harness, supports twenty models:

- Fable: `claude-fable-5-2`, `claude-fable-5-1`, `claude-fable-5`
- Mythos: `claude-mythos-5-2`, `claude-mythos-5-1`, `claude-mythos-5`, `claude-mythos-preview`
- Opus: `claude-opus-5-6`, `claude-opus-5-5`, `claude-opus-5`, `claude-opus-4-8`, `claude-opus-4-7`, `claude-opus-4-6`, `claude-opus-4-5-20251101`
- Sonnet: `claude-sonnet-5-6`, `claude-sonnet-5-5`, `claude-sonnet-5`, `claude-sonnet-4-6`
- Haiku: `claude-haiku-5-5`, `claude-haiku-4-5-20251001`

The model is one part of an agent's definition, next to its system prompt, tools, MCP servers and skills.